**Decision guide: customer-side problems at RFQ intake**

The customer-inquiry-intake skill in the Claude for Manufacturing plugin gives Claude a fixed response to several situations that arise from what a customer sends, or fails to send, with a request for quotation (RFQ).

**Does the RFQ revise one already received?** Detect the relationship and link the two. A duplicate inquiry must not be created.

**Is the new message a reply to the plant's open questions?** Handle it exactly as a revised RFQ. The answers revise the inquiry that already exists and never open another.

**Does the drawing lack a revision?** Enter that on the missing register, the skill's list of things that were never stated, and also put it to the customer as a question.

**Has the customer said a change is coming?** Take both actions here too: a missing-register entry and a question.

**Do the customer's terms clash with the plant's standard terms?** Flag the clash. Silent acceptance is ruled out.

**Has the customer stopped replying?** Once the configured interval has passed, surface the inquiry as stale and attach the provisional bid/no-bid recommendation together with the questions still open. Two mistakes are to be avoided in this case. Closing the inquiry is one, because a timeout is never a decline and the inquiry stays open. Letting it go quiet is the other, since the skill identifies that as the way the unbid book, the set of RFQs that never got a bid, grows.